Documenting existing repositories, splitting hard problems into manageable steps, and carrying work from an incremental solution through to written, tested and committed code were three jobs that one fintech engineering team gave to a single tool. Features like Claude.md kept context structured, and the lifecycle work covered new and existing projects alike. Anthropic's customer story identifies the team as CRED's, in India, and the tool as Claude Code, Anthropic's command line tool for delegating coding tasks from the terminal.